Key-value data on a Claude Managed Agents session on Amazon Bedrock is edited key by key. A string value creates the key or overwrites it, and a null value removes it. These edits go in the `metadata` body parameter of the beta Update Session endpoint, `POST /anthropic/v1/sessions/{session_id}`; a request without that parameter leaves everything stored unchanged. Null belongs on individual keys only, never on `metadata` itself. For example, to delete the key `foo`:

```json
{"metadata": {"foo": null}}
```